**Q: New to Claude Sonnet 5.5. I set thinking to disabled and the error mentions something called `between_tools`. What is that?**

It's how you turn thinking off on this model. Claude Sonnet 5.5 returns a 400 for `thinking: {type: "disabled"}` and asks for this instead:

```json
"thinking": {"type": "between_tools"}
```

In that mode Claude Sonnet 5.5 does not think before it responds. You may still see thinking blocks in Claude API responses, though: the short updates the model writes between tool calls are returned in that block type, so make sure your response handling can cope with them.

If you don't need thinking fully off, the other option is to leave it on and choose a lower effort.